**Acceptance tests before launching EFS for end customers on Amazon Bedrock**

These checks suit a platform, meaning a company that serves Claude to its own end customers through Amazon Bedrock, where some customers use Enterprise Frontier Safeguards (EFS) and others don't. EFS keeps retained prompts and responses in storage that the customer controls.

**Test 1: identifiers for a customer without EFS.** Capture an outgoing request. It passes if the user profile ID is present and no project ID appears. Amazon stores and reviews such a request if it is retained.

**Test 2: the "workspace without EFS" path.** Find every step copied from Claude Platform EFS instructions that calls for a workspace without EFS. Each should now send requests without a project.

**Test 3: identifiers for an EFS customer.** The request names both the project and its linked user profile. Inspect the request itself, because one that names no project can be served without EFS and return no error.

**Test 4: storage.** Setup ran through AWS rather than the Claude Platform procedure, with the bucket and key saved on the project.

**Test 5: Safety Case retrieval.** A Safety Case reports possible misuse found by automated review. The review tooling passes if it reads Case files from `review-cases/` in the bucket, since files are the only way Cases are delivered on Amazon Bedrock.

**Test 6: alerting.** S3 event notifications are configured for new Case files. On Amazon Bedrock they replace the alerts described for Claude Platform. Confirm that they reach whoever must respond, since a response should be saved within 7 calendar days of a Case's arrival.